While wiring a weather lookup into a sailing planner, a developer logs Claude's streamed tool call and finds arguments that look broken: an opening brace, a key and half a city name. He expected a tidy object.

Nothing is broken. In a Claude Messages API stream, a `tool_use` content block holds Claude's call to a tool, and its deltas (incremental updates) build the block's `input` field. They have type `input_json_delta` and carry a `partial_json` field. This delta object shows the shape:

```json
{"type": "input_json_delta", "partial_json": "{\"location\": \"San Fra"}
```

To support maximum granularity, these deltas are partial JSON strings, so a single one need not be valid JSON. The final `tool_use.input`, by contrast, is always an object. The planner should treat each `partial_json` value as a piece of text to collect, and pass the weather function the finished object.